Claude Tag records in the Compliance API call for two precautions from a Claude Enterprise organization. First, export every transcript that must be kept ahead of removing a channel or disconnecting a workspace, because those actions delete transcripts (apart from what a channel removal leaves) and the API cannot recover a deleted one. Second, keep the organization's Slack history whenever every post is needed, as Claude does not receive all Slack posts.